An administrator at an engineering consultancy offered one plugin marketplace with a dozen plugins. He wanted the timesheet plugin on every computer, two others optional, and an experimental one withheld, and he was about to split the marketplace to get that.

Splitting was unnecessary. For third-party (3P) deployments, Claude Desktop v20.3155.1 (2026-12-24) added settings for single plugins. When an `allowedPluginMarketplaces` entry sets `installationPreference` to `by_plugin`, its `plugins` can set each plugin to `available`, `auto_install`, `required`, or `not_available`. He could mark the timesheet plugin `required`, the optional two `available`, and the experimental one `not_available`. The order of work matters: all devices must be updated first, because older versions of Claude Desktop ignore such an entry. Claude Code in a terminal ignores it as well.